After a person asks Claude for a prototype or mockup, the result shows up beside the chat, so the conversation and the design are in view together. The user moves around by panning and gets closer or farther by zooming. In Claude Design, that surface is the canvas, and the frame that holds each individual screen on it is called an artboard.